Three years ago a regional cleaning company settled a dispute over how it had labelled some workers, and its people manager now wants to bring on a scheduler as a contractor. He needs to tell the company's lawyer where this new deal is most exposed. When a user whose Role is Non-lawyer has not reviewed the call with an attorney, the `worker-classification` skill in Anthropic's claude-for-legal employment-legal plugin has Claude prepare a brief for that attorney.

One line of the brief is "What could go wrong". It holds two things. The first is the misclassification theory that this arrangement most likely fails on. The second is a prior-audit or settlement overlay, included if one exists. For this manager, the earlier settlement is the kind of history that second part covers.